For a lightweight task with a trivial response, the time spent requesting an operation and passing its result back can be larger than the task itself. A minimum of one additional round trip comes with every call that Claude makes to a tool. When that latency would make up most of the response time, tool use is the wrong approach for a Claude API application.